**Adding and removing watchers on a Jira Cloud issue**

Removing a watcher sends no request body at all; the user goes in the URL as `?accountId=...` on a DELETE. Adding one is a POST whose whole body is a JSON string containing the `accountId` (Jira Cloud's user identifier), with no object around it. A GET is available on the same path. The `jira-api` skill of Anthropic's Jira plugin (anthropics/claude-tag-plugins) spells out these formats for `/rest/api/3/issue/{keyOrId}/watchers`.